An Owner at a camping-gear retailer is asked for a new credential so that an engineer can redeploy the link between claude.ai and the returns MCP server. She opens the existing link's page and can't find anywhere to create one.

That absence is a clue about the MCP tunnel's type. In Claude Enterprise, a tunnel's page in claude.ai belongs to a research preview tunnel when it shows any one of these signs:

- a **Beta** badge
- a **Beta token** label
- no **Connect tokens** area

The Docker Compose setup has the Owner click **Create connect token** under **Connect tokens** on the tunnel's page. An organization that already has a research preview tunnel doesn't begin there. The Owner and the engineer first read the "Upgrading from research preview" guidance, before any work on the Linux host.